Claude Tag bills a DM from a member without a Claude account to the organization only when five conditions hold. The Slack workspace is paired to that Claude organization. The toggle restricting who can use Claude is off, its default. **Allow direct messages** is on, its default. Claude is on for the workspace through **Enable Claude Tag in this workspace**, through **Respond in all channels** on the **Slack** page when the workspace follows it, or through **Respond in channels** where that single switch appears instead. The member is a full member, not a Slack guest. Otherwise Claude doesn't act on the DM and nothing bills.